**To save money I'd like to move our code-driven tool calls to Claude Haiku 4.5. Any gotchas?**

One that rules it out: Claude Haiku 4.5 doesn't support programmatic tool calling, the feature that lets Claude's code call your tools from a code execution container. The trap is that Claude Haiku 4.5 does accept the `code_execution_20260120` and later tool versions, so an accepted tool version tells you nothing about this feature. If you want a Haiku model, claude-haiku-5-5 is supported.

For any candidate model, check before sending a request: read its `capabilities.code_execution.supported` value from the Models API, which shows whether programmatic tool calling is available on it.